**Q: Quick check: Claude Security moved to Claude Mythos 5.2 for its scans, yes?**

Yes. When Anthropic announced Claude Fable 5.2 and Claude Mythos 5.2 in its claude.com changelog, it said that Claude Security now scans with Claude Mythos 5.2. That model is the same one as Claude Fable 5.2, offered under the Mythos name to organizations in Anthropic's Cyber and Life Sciences Verification Programs. The change to Claude Security's scanning was announced as part of the release of the two models.